A finance analyst at a logistics firm compares two numbers every month: what developers see in their terminal as the cost of a coding session, and what the company's central meter records. She wants both to be based on the same rates.

Her company routes Claude Code, Anthropic's agentic coding tool, through a Claude apps gateway configured in `gateway.yaml`. Claude Code version 2.1.268 added what she needs. When `pricing:` is set in `gateway.yaml`, signed-in Claude Code clients receive the same rates through managed settings, the settings administrators deliver to clients. As a result, the `/cost` command and telemetry match the gateway's spend meter.

She asks the gateway administrator to set `pricing:` in `gateway.yaml`. The rates go to clients that are signed in, so she also checks that the developers have signed in to the gateway.